**`"oversized_image": "error"` for coordinate workflows**

`"oversized_image": "error"` marks an image block so that the Claude API rejects a picture that is too large and does not resize it. It is set by way of the block's `transformations` field. The option matters most in coordinate workflows, where an application asks for points or bounding boxes. Claude models, Claude Opus 5.6 among them, report pixel positions relative to the image as processed after resizing, so an error alerts the developer before positions refer to a smaller copy.